**To edit a queue in the Zoom Contact Center API, I send a PUT to the queue's path, right?**

No, the method is PATCH. According to the Contact Center reference in the partner-built Zoom plugin for Claude, a single queue lives at `/contact_center/queues/{queueId}` and has three operations: GET reads it (`getAQueue`), PATCH updates it (`queueUpdate`) and DELETE removes it (`queueDelete`). The names in parentheses are operation IDs. The collection path handles the rest: GET `/contact_center/queues` lists queues (`listQueues`), and POST on that same path creates one (`queueCreate`).

```
GET    /contact_center/queues
POST   /contact_center/queues
GET    /contact_center/queues/{queueId}
PATCH  /contact_center/queues/{queueId}
DELETE /contact_center/queues/{queueId}
```